Going component by component through a Managed Agents deployment that you host shows which secret each one carries. A worker that polls for work carries an environment key. The server, which calls the inference provider, carries the inference credential. Application code, the `ant` CLI, and the admin CLI all send requests to the server, and they carry the server API key. Together these make up the three credentials of self-hosted Claude Managed Agents.